Showing a participant's video in a web page requires an element that the app can append to a container, and the video later has to be detached for that user. With the Zoom Video SDK for Web, the element comes back from `stream.attachVideo(userId, VideoQuality.Video_360P)`, and `stream.detachVideo(userId)` does the detaching. Here `stream` is the media stream taken from the client after the session has been joined.

```javascript
const videoElement = await stream.attachVideo(userId, VideoQuality.Video_360P);
container.appendChild(videoElement);

await stream.detachVideo(userId);
```